A planetarium wants a Java service that answers visitors' questions on lobby screens. Its developer has never called Claude and asks for the shortest path from an empty class to an answer.

With the Anthropic Java SDK, that path has three steps. `AnthropicOkHttpClient.fromEnv()` creates a client from credentials in the environment. A `MessageCreateParams` object then describes the request: the model id, a token limit and the user's message. Finally, `client.messages().create(params)` sends it and returns a `Message`.

```java
import com.anthropic.client.AnthropicClient;
import com.anthropic.client.okhttp.AnthropicOkHttpClient;
import com.anthropic.models.messages.Message;
import com.anthropic.models.messages.MessageCreateParams;

AnthropicClient client = AnthropicOkHttpClient.fromEnv();

MessageCreateParams params = MessageCreateParams.builder()
    .model("claude-opus-5-6")
    .maxTokens(16000L)
    .addUserMessage("What is the capital of France?")
    .build();

Message response = client.messages().create(params);
```

Two classes named `MessageCreateParams` exist. The one in `com.anthropic.models.messages` goes with `client.messages()`; the one in `com.anthropic.models.beta.messages` goes with `client.beta().messages()`.